A bedtime-story app fakes a typing effect. It waits for Claude's entire story, then reveals the words one by one with a timer. Children still face a blank page for the whole wait, and the animation only adds to it.

The Claude Messages API can deliver the response in pieces instead. Adding `"stream": true` when creating a Message makes the API stream the response incrementally using server-sent events (SSE):

```json
{
  "model": "claude-opus-5-6",
  "max_tokens": 1024,
  "messages": [{"role": "user", "content": "Tell a story about a sleepy fox."}],
  "stream": true
}
```

Each event has two parts: a named event type and associated JSON data. An event that carries text looks like this:

```sse
event: content_block_delta
data: {"type": "content_block_delta", "index": 0, "delta": {"type": "text_delta", "text": "Hello"}}
```

The app can show each piece of text on arrival and remove the timer.